**Budgeting question: is EFS completely free, cloud costs included?**

Anthropic's part is free, but storage is not. Anthropic doesn't charge for Enterprise Frontier Safeguards (EFS), the beta Zero Data Retention offering for eligible organizations using Claude's most capable models. Your API pricing stays the same, and so do your rate limits and model behavior.

The cost to budget for comes from your cloud provider. EFS writes Sealed Safety Data (encrypted prompts, responses, and model reasoning) to a bucket that you own, and the provider bills you for that storage as usual. That bill includes reads, writes, and data egress.